The build at a small game studio prints screen after screen of logs. A programmer there has her coding assistant run it several times an hour and asks a colleague whether all that text goes away once the build finishes.

It stays. In Claude Code, command output is added to the conversation just like a file, and it remains there for the rest of the session. Because each request contains the whole conversation so far, those logs go back to the model on every later turn.

Lydia Hallie's article "Maximizing the value of your Claude Code sessions," published August 14, 2026, offers two remedies. The programmer can add quiet flags to noisy commands so they print less, or she can run those commands in a subagent.